**Out of habit I quit and relaunch Claude Code whenever I edit `settings.json`. Is that actually necessary?**

Usually not. Claude Code watches your settings files and reloads them on change, covering user, project, local, and managed settings. Most edits reach the running session without a restart, including changes to `permissions`, `hooks`, and credential helpers such as `apiKeyHelper`.

Two exceptions matter. Managed settings delivered through MDM or from the claude.ai console arrive in a running session on a schedule, not at the moment they're saved. Also, some keys, such as `model` and `effortLevel`, are read only once at session start, so editing them in a file doesn't affect a session that's already open.